Contextual briefings, compliance checks, templated replies to legal inquiries, risk classification, meeting preparation and contract review each have a skill of their own in one Claude marketplace listing. The six matching names are `brief`, `compliance-check`, `legal-response`, `legal-risk-assessment`, `meeting-briefing` and `review-contract`. They are the skills displayed on the page for the Legal plugin, which serves in-house legal teams.